The developer of a language practice app worries that once a backup model answers a learner, later turns will keep landing on the backup. She wants to know which requests are affected.

Her concern is sticky routing in server-side fallback on the Claude API: for about an hour after a fallback, certain requests for the same conversation might skip the requested model. Her app uses message threads (beta, header `message-threads-2026-08-12`), where a create request stores the conversation and continue requests send only new messages.

A continue request never starts sticky routing and never uses it. The routing begins after a create request or a request without `thread` falls back, and it might then redirect later create requests that include `fallbacks`.

Account settings matter as well. Sticky routing doesn't apply when the organization or workspace uses zero data retention or customer-managed encryption keys.